**Claude Haiku 5.5, 1B posts/month, text moderation. Ballpark cost?**

Anthropic's estimate is $3,610 USD per month. It assumes 100-character posts, 1 token per 3.5 characters, a 3% flag rate and 50 output tokens per flagged message. With MTok meaning one million tokens, the arithmetic for Claude Haiku 5.5 is:

| Item | Volume | Price | Cost |
|---|---|---|---|
| Input | 28,600 MTok | $0.10/MTok | $2,860 |
| Output | 1,500 MTok | $0.50/MTok | $750 |
| Total | | | $3,610 |

Input makes up most of the bill, since every post is read while output is counted only for the flagged ones. The figure is based on a batch processing prompt, and actual costs might differ.